An on-call engineer named Tomás can see from proxy logs that his MCP (Model Context Protocol) server is busy, but not which tool, prompt or file the requests target.

The `Mcp-Name` header answers this. In the MCP Streamable HTTP transport, revision 2026-07-28, it is REQUIRED for `tools/call`, `resources/read` and `prompts/get` requests, and it mirrors `params.name` or `params.uri` from the JSON-RPC body. Logging it shows entries such as `Mcp-Name: get_weather`.

Some logged values will look scrambled. When the source value cannot be safely represented as a plain ASCII header value (non-ASCII characters, for example), the client MUST encode it in the Base64 sentinel format, which wraps the Base64 of the UTF-8 text in fixed lowercase markers:

```text
Mcp-Name: =?base64?{Base64EncodedValue}?=
```

Tomás's log tooling has to decode such values to inspect them.